# Acceptance test plan for an EFS request router on Amazon Bedrock

**Scope.** The router forwards Claude requests for end customers who use Enterprise Frontier Safeguards (EFS), under which retained prompts and responses stay in customer-controlled storage. Every EFS end customer owns a pair of IDs: a Bedrock project and the user profile linked to it.

| Test | Input | Pass condition |
| --- | --- | --- |
| T1 | Any EFS request | It targets `bedrock-runtime` in the project's Region and names both IDs. |
| T2 | Messages API call, plain and streaming | The `anthropic-workspace-id` header holds the project ID, and the body holds `user_profile_id`. |
| T3 | `Converse` call, plain and streaming | The body holds `projectIdentifier`, and `additionalModelRequestFields` holds `user_profile_id`. |
| T4 | Call built with an AWS SDK | The project ID is passed as `projectIdentifier`. |
| T5 | Project A sent with customer B's profile, or with none | The router surfaces the 400 error. |
| T6 | EFS customer with an empty project ID | The router blocks the call itself. |
| T7 | Project ID plus an application inference profile | The router rejects the combination, which isn't allowed. |
| T8 | Customer marked as leaving EFS | The router sends requests without a project. |

**On T6.** Assert on the outgoing request and not on the response. Without a project, the request can be served outside EFS and return no error.

**On T8.** This behavior must be live before the operator disables EFS for a customer who leaves or loses approval:

```bash
aws bedrock put-trusted-access-program-project-enrollment \
  --program-identifier anthropic-efs \
  --project-identifier "$PROJECT_ID" \
  --opt-in disabled \
  --region us-east-1
```

Afterward, a request that still names the project can fail with a 400 error, and Amazon stores and reviews that customer's retained requests.